Some claim terms can be read narrowly or broadly, and the infringement answer may turn on which reading holds. In that case both constructions are written down and the term is flagged, leaving the choice to an attorney. Induced, contributory and divided infringement receive even lighter treatment: a note that they may apply and call for patent counsel, with no full analysis. These limits are placed on Claude by the freedom-to-operate skill `fto-triage` in the ip-legal plugin of Anthropic's claude-for-legal repository.